Perhaps you used Claude on a shared computer and left without signing out, or perhaps you think someone else has gotten into your Claude account. Both cases call for the same remedy, which ends the account's sign-ins across all devices together. That remedy is to log out of all active sessions, available in Settings > Account at claude.ai in a web browser but not currently in the mobile apps.